**Reviewing a colleague's script and I can't tell what all these `None` values do. Do they just mean "skip this field"?**

```python
cleared_agent = client.beta.agents.update(
    agent.id,
    description=None,
    metadata={"team": None},
    multiagent={"type": "multiagent_20261001", "workflows": None},
)
```

No, each `None` is an explicit instruction. In this Python SDK update to a Claude Managed Agents (beta) agent, skipping a field means omitting it. The three values do different things:

* `description=None` clears the agent's description.
* `metadata={"team": None}` deletes the `team` key and preserves the other keys.
* `"workflows": None` resets `workflows` to its default, which turns dynamic workflows on.

Check that the last effect is intended, because it is easy to misread as disabling them. The call also omits `version`, so it applies whatever the agent's current version is.